Tomorrow morning Kenji meets the owner of a plumbing company, one of his agency's clients, and he needs a full picture of that one business along with a list of next steps. The data sits in several parts of SearchAtlas.

In the SearchAtlas Toolkit plugin on the Claude marketplace, the `/business-report` command is described as a single-business deep dive. It pulls OTTO project data, the brand vault, Site Explorer, GBP (Google Business Profile), PPC (pay-per-click ads) and LLM visibility from SearchAtlas. It then presents a structured report with actionable recommendations. Kenji runs:

```
/business-report
```

Because the command focuses on one business and draws on those six areas, it matches a meeting about a single client and gives him recommendations to bring.